**Q: How can I check which tools my MCP server is actually exposing, and what arguments each one expects?**

Open the Tools tab in the MCP Inspector, the browser-based debugger included with the Python MCP SDK. It lists every tool available from the connected server. Select one, and the inspector shows that tool's details along with its input fields.

A document server, for example, might list `read_doc_contents` and `edit_document`. Selecting `read_doc_contents` brings up a panel with a `doc_id` field to fill in. Start the inspector with `mcp dev mcp_server.py`; in version 2, the Tools tab appears after you turn on the switch on the server's card and the status reads "Connected".